**Using `resolveSettings()` to trace one key**

`resolveSettings()`, an alpha function of the TypeScript Agent SDK, can report both the value of a Claude Code setting and the source that set it. Pass a project directory as `cwd` and the sources to load as `settingSources`, then read the same key from `effective` and from `provenance`.

```typescript
import { resolveSettings } from "@anthropic-ai/claude-agent-sdk";

const { effective, provenance } = await resolveSettings({
  cwd: "/path/to/project",
  settingSources: ["user", "project", "local"],
});

console.log(`Cleanup period: ${effective.cleanupPeriodDays} days`);
console.log(`Set by: ${provenance.cleanupPeriodDays?.source}`);
```

If no settings file on the machine sets `cleanupPeriodDays`, both lines print `undefined`. That output is expected and does not signal an error.